The Claude for Nonprofits plugin is a set of skills and connectors for Claude. It was built with about 30 nonprofits. A Claude changelog entry announced it under the title "Claude for Nonprofits adds a plugin for fundraising, marketing, and hiring," and the entry lists Claude as the product, Plugins as the feature, and Team and Enterprise as the account types.